Cleaning up too much after Claude Desktop has moved from a cloud provider to Claude Enterprise takes away something users may still need. The data from the cloud provider app, called Claude (third-party), has to be kept, and `importThirdPartyHistoryIntoOrgUUID` has to remain deployed. What users create in Claude Enterprise isn't copied back to the third-party side and won't appear there. Both the retained data and the deployed key are required by **Settings > Privacy > Import**.